**Passing email addresses and Okta metadata to Claude**

For Okta to send a person's email address to Claude in a SAML sign-in, the Okta field `user.email` is entered as the value of an attribute named `email`, which is added under Attribute Statements in the Okta app. Claude's side of the setup also asks for an XML file from Okta. When the WorkOS setup flow in Claude's Identity and access settings prompts for an upload, the admin supplies that file, which Okta offers for download as the Identity Provider metadata.